A consultant has tested her Claude Code plugin and now wants other people to be able to find it. She is in Phase 8, Documentation & Next Steps, of `/plugin-dev:create-plugin`, the guided plugin-building workflow in Anthropic's plugin-dev plugin.

That phase includes a step for adding a marketplace entry. The workflow gives Claude three tasks: show her how to add the plugin to `marketplace.json`, help draft the marketplace description, and suggest a category and tags.

The step is conditional and applies only if the user is publishing. Someone building a plugin for personal use can skip it, since Phase 8 ends with a complete, documented plugin that is ready for either use or publication. For the consultant, the marketplace step comes after the README check and before the final summary of what was created.